**File store: three operator responsibilities**

The file store keeps the contents of every file for the Files API (preview) on self-hosted Claude Managed Agents. Three tasks fall to the operator:

1. Back it up, since database backups don't contain file contents.
2. Encrypt it, since the server doesn't.
3. Limit access to this one deployment, since a server running on a copy of the database, such as a staging server, can delete the files.